While writing a research helper for a newsroom in Go, Ingrid found her own request loop hard to get right: she couldn't decide which replies from Claude meant "continue" and which meant "finished."

The Anthropic Go SDK's `BetaToolRunner` makes that decision from each message's `StopReason`, the value giving why Claude stopped:

- `pause_turn` or `compaction`: the runner sends the turn back unchanged so the server can resume it.
- `tool_use`: it executes the requested tools and adds the results to the conversation.
- Any other reason, such as `end_turn` or `max_tokens`: it ends the loop and returns that final message without running tools.

One consequence matters for Ingrid. Because `max_tokens` also ends the loop, the final message she receives may have stopped for that reason and not for `end_turn`. Its `StopReason` tells her which. The runner is created through `client.Beta.Messages.NewToolRunner`.